**Would `top_p` 0.9 work on Claude Haiku 4.5?**

The answer depends on thinking. On Claude API version `2023-06-01`, a non-thinking request may use `top_p` anywhere from 0 to 1, `temperature` from 0 to 1, and `top_k` of 0 or more. A thinking request is held to `top_p` 0.95–1, `temperature` 1 only, and no `top_k`, so 0.9 gets a 400 error, like any value outside these ranges. Claude Haiku 4.5 shares the rule with Claude Opus 4.6, Sonnet 4.6 and Opus 4.5.